# Test plan: a long-form report writer upgraded to Claude Haiku 5.5

The application under test calls the Messages API to draft multi-page reports. It is changing from `claude-haiku-4-5` to `claude-haiku-5-5`.

**Test 1: token baselines.** Run token counting on every prompt fixture with `model` set to `claude-haiku-5-5` and store the results as new baselines. Expect them, and the `usage` fields in responses, to exceed the Claude Haiku 4.5 values for identical text. A test that still asserts the old numbers is itself wrong.

**Test 2: output length.** Generate the longest typical report under the existing `max_tokens` value. A fixed number of tokens holds less text on Claude Haiku 5.5, so a limit tuned on Claude Haiku 4.5 might cut off a report of equivalent length.

**Test 3: cost alerts.** Confirm that alert thresholds come from Claude Haiku 5.5 counts and prices, with its higher prices for long prompts included.

**Test 4: former prefills.** A prefill is a final assistant turn that the model continues, and Claude Haiku 5.5 rejects it with a 400 error. Check that each old use has its replacement:

| Old purpose | Expected replacement |
| --- | --- |
| Forcing an output format | Structured outputs, or tools with enum fields for classification |
| Skipping a preamble | A system prompt request for a direct answer |
| Reminding the model of context | Text in the user turn |
| Continuing a cut-off report | A user message quoting the partial output |

For the last row, the final message should have the user role and read along these lines: "Your previous response was interrupted and ended with `[previous_response]`. Continue from where you left off."